**Domain lists are baked in once a session starts, aren't they? I've been recreating sessions every time I need to block a site.**

Recreating isn't necessary. Claude Managed Agents (beta) lets you change `allowed_domains` or `blocked_domains` for `web_search` and `web_fetch` on an existing session by updating the session's tools. The session has to be idle when you do it, and the new lists hold for the rest of that session.

The update is validated like any other request that supplies `tools`. Each entry can set only one of the two lists, and a list holds 1 to 64 domains with no duplicates. An empty list is rejected with a 400 `invalid_request_error`, so omit the field or send `null` to lift the restriction.